**Can I reuse my OAuth Client ID and Secret to stream media from a Zoom Video SDK session, and will my streaming code need a rewrite?**

The credentials can't be reused, but the protocol stays the same. According to the zoom-rtms skill in the partner-built Zoom plugin of the anthropics/knowledge-work-plugins repository, Zoom Realtime Media Streams (RTMS) for Zoom Video SDK requires a Video SDK App, which supplies an SDK Key and SDK Secret. An OAuth Client ID and Secret, as used by the General App for Zoom Meetings, is not what Video SDK takes.

Once the connection is established, the skill says the protocol is identical to the one used for meetings. The app type, credentials, start event (`session.rtms_started`) and payload identifier (`session_id`) are what differ.